**Q: My nightmare: the Claude agent tells a customer something that isn't our policy, or agrees to a deal nobody approved. Which guardrails cover that?**

Those two failures map to two guardrails that Anthropic recommends for a Claude customer service agent.

The first is cross-checking information: verify that the agent's responses align with your company's policies and with known facts. That addresses the reply that misstates what your company offers.

The second is avoiding contractual commitments: ensure that the agent doesn't make promises or enter into agreements that it is not authorized to make. That addresses the unapproved deal. The limit is set by authorization, so the test for any promise or agreement is whether the agent was authorized to make it.